**What shape does the federation issuers list come back in?**

*Writing a parser before I have credentials to test with. Does the Claude API return a bare array when I list federation issuers, or is it wrapped?*

It's wrapped. The beta List Federation Issuers endpoint, `GET /v1/organizations/federation_issuers`, returns an object with two fields:

- `data` is an array of `BetaFederationIssuer` objects, one for each issuer on the page.
- `next_page` is a string or null. A string is an opaque cursor for the next page, and null means there are no more results.

Your parser should iterate over `data` and type `next_page` as nullable. When you do get credentials, ask for an OAuth access token with the `org:admin` scope, because the endpoint does not accept Admin API keys.